**Q: If Anthropic never connects into my network, how do memory files end up in my self-hosted Managed Agents sandbox?**

Your own worker fetches them. The two environment types materialize memory stores differently. In a cloud environment, Anthropic runs the container and mounts a live FUSE filesystem. In a self-hosted environment, the SDK worker downloads a working copy and syncs it. That worker is `EnvironmentWorker`, or its single-item method: `handle_item()` in Python, `handleItem()` in TypeScript, `HandleItem()` in Go.

The copies land under `/mnt/memory/`, the same path cloud sessions use. The worker reconciles after tool calls, at most once per sync interval (default 15 s), and the store on Anthropic's side remains the source of truth. A change from one self-hosted session reaches another running session only after both have synced.